The `fallbacks` field of server-side fallback, the beta Claude API feature that retries a refused request on another model, can name models as a list. Each attempt is billed at the prices of the model that ran it, so an explicit list tells the developer in advance which prices can apply. The tradeoff is maintenance: the developer has to keep the list current.